Installing UV, a fast Python package manager, takes one shell command:

```
curl -LsSf https://astral.sh/uv/install.sh | sh
```

That command appears in the Claude marketplace listing for Android-MCP, because the Android MCP server names UV as one of its minimum requirements. Anyone who wants fuller steps is sent by the listing to the UV documentation, found at https://github.com/astral-sh/uv.